**Claude Sonnet 5.6 tokenizer compared with 4.x models**

The tokenizer in Claude Sonnet 5.6 turns the same text into about 30 percent more tokens than Claude Sonnet 4.6, Claude Sonnet 4.5, Claude Sonnet 4 and Claude Haiku 4.5 do. The exact increase depends on the content. When migrating Messages API code from one of those models, revisit cost estimates and the `max_tokens` value (`maxTokens` in the Java and PHP SDKs, `MaxTokens` in the C# and Go SDKs).